Every Friday, an internal communications specialist at a software company posts a roundup of what coworkers have offered to the shared collection of Claude skills and plugins. She wants brand-new items in one list and revisions of existing items in another, and she has been sorting them by hand.

One field in the Compliance API activity feed does the sorting. `GET /v1/compliance/activities` returns an `org_library_submission_created` activity whenever a member submits their own skill or plugin for publication into the organization library. Its optional `updates_published_plugin_id` names the existing library entry that the submission proposes to update, and it is unset for a new entry. The field is an optional string or null, so her script should treat both an absent value and a null as a new entry. A value marks only a proposed update; the decision is recorded as `org_library_submission_resolved`.